**Q: I'm new to all this and just added WeInc's Instant Website to Claude. What am I supposed to type first?**

The listing for Instant Website by WeInc in the Claude marketplace offers four starter prompts: "Make me a website", "Website in seconds", "Put my business online" and "Change my website". For a first site, "Make me a website" is a direct way to begin. Tell Claude what your business does, and Claude writes the words from your description and shows a private preview in the chat. You will need a WeInc account, which you can create free when Claude asks you to sign in.